A state with nothing to report yields an empty JSON array as structured content, not an error, in the example Rust Model Context Protocol (MCP) weather server on `rmcp`. The human-readable text in that case is "No active alerts for this state." The tool that behaves this way is `get_alerts`. It chooses the text by checking its `Vec<Alert>`, and uses the `format_alert` helper to render each alert when the list is not empty:

```rust
let text = if alerts.is_empty() {
    "No active alerts for this state.".to_string()
} else {
    alerts
        .iter()
        .map(format_alert)
        .collect::<Vec<_>>()
        .join("\n---\n")
};
```